**Copying Claude for M365 data off a Mac or Windows device**

An administrator who wants a copy of a user's Claude for M365 data, or just a report of what exists, has scripts for macOS and Windows that leave Office's storage unchanged. Naming a folder makes it the only place written to, and omitting arguments produces a report with no copying. People working in new Outlook on Windows or in Office on the web fall outside the scripts' reach and need to keep their skills, transcripts, Instructions and Writing style text themselves. Install the `claude-for-msft-365-install` plugin, then run:

```
/claude-for-msft-365-install:export-data
```